`pdf/SKILL.md`, the main file of Anthropic's example PDF Agent Skill, contains an overview and a Python quick start that uses `pypdf`:

```python
from pypdf import PdfReader, PdfWriter

# Read a PDF
reader = PdfReader("document.pdf")
print(f"Pages: {len(reader.pages)}")

# Extract text
text = ""
for page in reader.pages:
    text += page.extract_text()
```

Its overview covers essential operations and delegates the rest. Claude is told to see `./reference.md` for advanced features, JavaScript libraries and detailed examples, and to read and follow `./forms.md` if a PDF form has to be filled out.